**I've always declared `logging` on my MCP servers and assumed it was a permanent part of the protocol. A colleague says it's going away. Who's right?**

Your colleague is closer. The `logging` field of `ServerCapabilities` in the Model Context Protocol (MCP) is deprecated as of protocol version 2026-07-28, under SEP-2577. It has not been removed, though: it remains in the specification for at least twelve months, and the deprecated features registry covers it.

The field is optional, and it is present if the server supports sending log messages to the client. The minimum baseline declaration is an empty object:

```json
{
  "logging": {}
}
```

That declaration is therefore still part of the 2026-07-28 schema, with deprecated status.